Some connector tools can make changes, and an organization decides whether members may mark them "Always allow" in Cowork, in cloud sessions, and in unified Chat and Cowork. Scheduled tasks can run such tools without approval even when that choice is turned off. The admin setting is labeled "Allow 'Always allow' for connector tools", and in the Compliance API's effective organization settings its state appears under the name `cowork_mcp_always_allow_enabled`.